**Q: New to this. The Claude Tag API wants a `workspace_id` and a `channel_id`. Where do I find them? The link I copied has something starting with E.**

Open Slack in a browser and go to the channel, and both IDs appear in the address. In `https://app.slack.com/client/T01ABCD2EFG/C05HJKL6MNP`, the workspace ID is `T01ABCD2EFG` and the channel ID is `C05HJKL6MNP`. The first ID should start with `T`. Since yours starts with `E`, reopen Slack using the workspace's own URL, and the address will show the ID that starts with `T`. Those two values go in the `slack` object when you set up a channel with the Claude Tag API, which is in beta for organizations on a Claude Enterprise plan.